**The environment secret of a Claude Code self-hosted environment**

The environment secret is the credential that authorizes a runner to register with a Claude Code self-hosted environment, a feature in public beta on Team and Enterprise plans. Registration is all it authorizes. It doesn't permit creating sessions, so it isn't accepted as authentication when a CI job dispatches a session with `claude -p`. Session dispatch takes a claude.ai OAuth token instead.